Defining an Anthropic workspace as code takes a short resource block that gives the workspace its `name`. After writing it, the user sets up a credential, runs `terraform init`, and then runs `terraform apply`. The getting-started example for the Anthropic Terraform provider uses the name research, and the resource type it relies on is `anthropic_workspace`.

```hcl
resource "anthropic_workspace" "research" {
  name = "research"
}
```

```sh
terraform init
terraform apply
```